**One of my members shows `amount = null` in `anthropic_beta_effective_spend_limits`. So that person has no spending cap at all?**

Not necessarily. In this Anthropic Terraform provider data source, a `null` in `items.amount` means only that no limit applies for that row's `period`. Each period resolves independently, so another period may still cap the member. A null on the daily row, for example, says nothing about whether a monthly limit applies, and you need to check the member's other rows.

When `amount` is set, it is the effective limit written as a non-negative integer decimal string in the minor unit of the row's `currency`. For USD, that unit is cents.